JP and AU are the two Asia Pacific inference profiles, each routing across multiple regions within a geography, for the Messages API on Claude in Amazon Bedrock. JP appears with Global in `ap-northeast-1` (Tokyo) and `ap-northeast-3` (Osaka). AU appears with Global in `ap-southeast-2` (Sydney) and `ap-southeast-4` (Melbourne). Global is the only type in `ap-northeast-2` (Seoul), `ap-south-1` (Mumbai), `ap-south-2` (Hyderabad), `ap-southeast-1` (Singapore), and `ap-southeast-3` (Jakarta).